Two researchers at a university lab run Code sessions from Claude Desktop on third-party (3P): one on a laptop and an SSH host, the other inside WSL. Their administrator must keep those sessions and has already raised the app's retention keys.

Claude Code's own cleanup needs a change as well. The administrator sets `cleanupPeriodDays` to `36500` in the Claude Code managed settings on both devices, on the SSH host, and in the WSL distribution. If the Code sessions get server-managed settings or a Claude apps gateway's `code` settings, the key goes there too.

Two related changes are deployed together with it. Where no managed settings exist yet, the new ones set `parentSettingsBehavior` to `"merge"`. Where developers sign in to the Enterprise Admin Console from Claude Code, `forceLoginOrgUUID` is set to the organization's ID. Claude Code then keeps those sessions' conversations, checkpoints, and large tool outputs.